A technical writer spent an afternoon on instructions for a device-troubleshooting agent: keep the answer short, don't paste raw log text, treat warnings as background. She asks whether a passing test suite proves those instructions are followed. In the support-desk example of Anthropic's single-agent-loop-kit, the as-tool plan (audit date 2026-10-09) found that it did not. The `diagnostics.md` prompt, at lines 3 to 5, says WARN lines are informational, limits the answer to five sentences, and forbids pasted log lines. Nothing in the eval graded those rules directly. Tasks t09 and t12 passed as long as the error code E42 and the fix appeared in the reply. The plan's break map, which lists the tasks that would notice each kind of break, accordingly marked "none" for these three rules under lost rule.